**Why `model` or `product` comes back null**

A per-user token report that shows null for `model`, `product`, `context_window`, `inference_geo`, `speed` or `rbac_group_id` may simply not have been grouped by that field. Values such as `claude-opus-5-5`, `chat`, `0-200k`, `global`, `fast` and `rbac_group_012rppKaSVsmTo6NqRDXQXNF` appear only for fields named in `group_by[]`, as in `group_by[]=product`. Even when grouped, a null `rbac_group_id` marks users in no team on that UTC day, and a null `inference_geo` means the region is not set. This is the behavior of Get Per-User Token Usage (`/v1/organizations/analytics/user_usage_report`), a legacy Claude API report for Claude Enterprise organizations with a `read:analytics` key.